A score of 4 out of 5 or higher, usually gathered from surveys after the interaction, is the satisfaction goal for a Claude support chatbot, and that measure is the customer satisfaction score, or CSAT. A second goal relies on sentiment analysis tools: take one reading as a conversation opens and another as it closes, then look for sentiment that held steady or improved in 90 percent of interactions. This second measure goes by the name sentiment maintenance.